A developer at a logistics company wants an agent to clean up shipment spreadsheets. Her team runs its own Claude Managed Agents server, and she has been pasting rows into chat messages and copying the results back by hand. She wonders how files are supposed to get to the agent and come back out.

A self-hosted Claude Managed Agents server offers two routes for this. Data reaches a session, which is one run of an agent in an environment, through the sandbox's working directory or through the Files API. Data leaves the session by those same two routes. For her spreadsheets, she picks either the working directory of the sandbox or the Files API to carry the input in and the cleaned output back, and the copying between chat messages can stop.